**In the Zoom plugin's Meeting SDK camera control sample, doesn't the helper pointer stay around after a declined request so you can retry with it?**

It doesn't. In the `CameraControlManager` example, `onCameraControlRequestResult`, the callback that reports the outcome of a remote camera control request, starts moving the camera only for `CameraControlRequestResult_Approve`, through the example's `OnCameraControlGranted()` method. Any other result clears the stored `IMeetingCameraHelper` pointer. Releasing control voluntarily also clears it, after a call to `GiveUpControlRemoteCamera()`:

```cpp
void onCameraControlRequestResult(unsigned int userId,
                                  CameraControlRequestResult result) override {
    if (result == CameraControlRequestResult_Approve) {
        OnCameraControlGranted();
    } else {
        m_currentCameraHelper = nullptr;
    }
}

void ReleaseCameraControl() {
    if (m_currentCameraHelper) {
        m_currentCameraHelper->GiveUpControlRemoteCamera();
        m_currentCameraHelper = nullptr;
    }
}
```